The turn span acts as the parent in the OpenTelemetry hierarchy of a Claude Managed Agents session with async tools (beta header `managed-agents-2026-04-01`). Its children include the spans of calls that the API runs, each attached to the turn span in which that call runs. A turn span covers one period of `running`, so a turn that goes idle at `requires_action` offers more than one possible parent. A call that has no event gets no span at all.